The flashcards skill in Anthropic's law-student plugin routes by flag. With `--drill` it puts due cards and new cards first, shows the question, waits for the student's answer, reveals the card's answer, takes a self-assessment, and then updates the card's bucket (its learning stage) and next review date. With `--review` the student browses the deck by bucket. With `--stats` the skill gives a progress snapshot and flags stuck cards for verbal drill.